**Our optimizer agent just writes "expect this to be cheaper" before each round of the Claude cost search. Should I demand more?**

Yes, make it predict in numbers before it measures. Each round's proposal should contain a point estimate and an 80% interval for every cell, where a cell is one configuration being tested, and it should do this for both score and cost. "Cheaper" can't be missed by much, whereas an interval can be checked. When the round finishes, compare each outcome with its interval. After misses, the optimizer shifts the next round's intervals and widens them. Run this way, every round of the cost-reduction search produces a measurement of your Claude app and also a correction of the optimizer's own predictions.